`runner.params[:messages].last` is the editing point for tool output in the Claude Ruby SDK's beta tool runner. After `runner.next_message` returns on a turn that used tools, the runner has added the results to its own message list automatically, as the final entry. No hook returns them separately, so code changes them in that list, and it must do so before the next request carries them to Claude.

```ruby
message = runner.next_message
tool_results_message = runner.params[:messages].last
```

Here `runner` comes from `client.beta.messages.tool_runner`.